Claude Duet is included with Pro, Max, and Ultra plans at no extra cost during the research preview. It draws on your plan's usage limits, meaning any five-hour session limit and your weekly limits, at the same rate as chats in Claude. Work done in the background counts as well, including the morning brief and check-ins. As a result, you may reach your limits sooner than you would with chat alone.